**Stopping Claude from reading other chats and tasks for all users**

Claude Desktop on third-party (3P) gives Claude two ways into a user's other sessions: a search and a list of tasks. One tool name is enough to end the search, but an administrator who wants both off for every user enters a pair. The pair has a side effect, because the second name takes away project chats as well, the chats where Claude starts and reads a project's threads. In the configuration source that applies on the device, these entries go in `disabledBuiltinTools`:

```json
[
  "mcp__session_info__list_sessions",
  "mcp__session_info__read_transcript"
]
```